Before a garden supply store launches its assistant, a reviewer wants to read the rules about store policies, orders and the catalog, and to see how the store's data is set apart. The store uses the shopping agent in Anthropic's repository anthropics/commerce-agents.

Three modules of the `shopping_agent` package, under `shopping-agent/core`, cover this. `grounding.py` holds the policy, order and catalog grounding rules, and those rules are for the earlier models. `fencing.py` and `memory.py` hold the `storefront_data` fence and the extraction prompt.

Two related places are worth the reviewer's attention as well. The grounding lexicons are part of `ShoppingAgentConfig` in `config.py`, and `build_dynamic_context` in `prompt.py` is the fenced, per-request part of the prompt.